`gh pr review` produces no output on success, according to the `review-pr` command in the anthropics/claude-cookbooks repository. The command marks this point as important and tells Claude to run the posting command only once:

```
gh pr review $ARGUMENTS --body "YOUR_REVIEW_BODY" --approve|--request-changes|--comment
```

An empty response is not a reason to retry, because the absence of output indicates that the review was posted successfully.